**Should we freeze the Anthropic C# SDK forever?**

*I've been burned by client libraries that break on every release. My instinct is to install the `Anthropic` NuGet package once and never touch it. Does Anthropic care about compatibility here?*

Yes. Backward compatibility is taken seriously in the C# SDK, and the stated aim is that you can count on upgrades going smoothly. The package generally follows SemVer conventions. That commitment isn't absolute, though: a minor version may carry an incompatible change to internals that are public but not meant or documented for external use, or one not expected to impact the vast majority of users. Freezing also has a cost, because upgrading to a new major version is how you move to a newer Claude API version, such as `2026-10-21` with 13.0.0.